Last time he set up credentials for a school-timetabling tool, a developer closed the terminal and lost them. Now he is about to run `cma-server-admin bootstrap`, the admin CLI command that creates an environment and key for his own workers on a self-hosted Claude Managed Agents server, and wants to know what to capture.

The output holds three export lines, a command that starts a worker, and the key's ID and expiry. The export lines and the final line look like this:

```text
export ANTHROPIC_BASE_URL='http://127.0.0.1:8400'
export ANTHROPIC_ENVIRONMENT_ID='env_...'
export ANTHROPIC_ENVIRONMENT_KEY='sk-ant-oat01-...'
# key id: 'etok_...'  expires: '...'
```

The environment key is displayed a single time. He should put the key, its `etok_...` ID and its expiry into a secret manager before closing anything. The key stops working after 365 days, so he also schedules its replacement ahead of that date.